**Using Try again on a stopped SSH task in Claude Desktop**

**Try again** is one of two ways to continue a task that stopped while you were away from a Claude Desktop SSH session, where Claude Code works on a remote machine. Open the task's session first, then select **Try again**. The other way is to send a message in the task's conversation. A task can stop like this while Desktop is disconnected, for example when Claude Code's sign-in on the remote machine expires.